Gate A of Anthropic's k12-check-for-understanding skill (repository anthropics/k12-teacher-skills) counts how many choices of a multiple-choice item can be defended. If none survives, the skill gives two explanations. One is that the key, the intended answer, is wrong and the item needs reworking. The other is that a figure isn't described: when the correct choice can't be told from the stem, the choices and the figure's `<title>`/`<desc>`, a student who can't see the picture can't tell either. In that case Claude adds the missing text and reruns the gate.